**Q: `claude --teleport` printed a message containing `was not checked out`. What do I do now?**

Finish the checkout by hand, in this order:

1. Stop any commands that Claude is still running in your checkout.
2. Run the git commands that `claude --teleport` printed, in your own terminal.

Also confirm that the branch is available in the first place. When you teleport a Claude Code cloud session, meaning you pull it into your terminal to continue locally, the session's branch must have been pushed to the remote for teleport to check it out. A branch that was never pushed doesn't meet that requirement.